# Worked example: reading a Claude tool-runner trace

This abbreviated OpenTelemetry trace came from the Claude Python SDK's tool runner (`client.beta.messages.tool_runner()`), which loops between Claude and your tools. The model was `claude-sonnet-5-5`, the only tool was `get_weather`, and content mode, which records message content, was on. SDK tracing is in beta, so these names can change between versions.

```
weather_question  [INTERNAL  UNSET  1.94s]
  anthropic.messages.tool_runner  [INTERNAL  OK  1.94s]
    anthropic.messages.create  [CLIENT  OK  1.31s]
      anthropic.message.stop_reason = tool_use
      gen_ai.usage.input_tokens = 397
      gen_ai.usage.output_tokens = 52
    anthropic.custom_tool_use get_weather  [INTERNAL  OK  0.00s]
      gen_ai.tool.call.id = toolu_01Fco8q4hEyZ4QFHvejscxZP
    anthropic.messages.create  [CLIENT  OK  0.59s]
      anthropic.message.stop_reason = end_turn
      gen_ai.usage.input_tokens = 484
      gen_ai.usage.output_tokens = 31
```

**Latency.** The `anthropic.messages.tool_runner` span (`gen_ai.operation.name=invoke_agent`) covers the whole loop, so its 1.94 seconds is the question's end-to-end latency.

**Cost.** That span has no usage attributes, so add up its children: 397 + 484 = 881 input tokens and 52 + 31 = 83 output tokens.

**Round trip.** The first request stopped with `tool_use`, and its `gen_ai.output.messages` contained a `tool_call` part with the arguments Claude chose, `{"city":"San Francisco"}`. The second stopped with `end_turn`. Its input was 87 tokens larger, growth caused by the tool call and result, and that is the visible price of the round trip.

**Tool execution.** The middle span is your function running (`gen_ai.operation.name=execute_tool`). Its name reads as tool kind, space, tool name. In content mode it also stores the input in `gen_ai.tool.call.arguments` and the output in `anthropic.tool_result.content`.

**Linking the three.** The value of `gen_ai.tool.call.id` ties the spans together. The same `toolu_` ID is on the first request's `tool_call` output part and on the second request's `tool_call_response` input part.